**`modelSettings`: saved effort per model**

`modelSettings` is the Claude Code setting that stores an effort level for each model you use. Claude Code writes `low`, `medium`, `high`, or `xhigh` under the current model in two situations. The first is saving the level as your default with `/effort` or the `/model` picker's effort slider, in an interactive session on your machine. The second is picking the level in the VS Code extension's model picker. In some sessions `/effort` applies to that session only.